**The header of a custom eval or hillclimb page**

The top of a custom page (an HTML view written in addition to the report builder's `report.html` in the `claude-api` skill's eval tooling) says what the page is. It lists the flow, the cases x reps (the number of eval cases by the repetitions of each), the grader and the model, including whichever of these exist yet. It also gives the build time and one plain sentence on what the page shows. Where a score appears, the header states what that score measures and which way is better.